**No organization identifier to fill in for Claude Tag calls**

Developers sometimes look for a place to put an organization ID when they build a call to the Claude Tag API, which is in beta for Claude Enterprise organizations only. There isn't one, because no request names an organization. The organization is taken from the credential: an Enterprise Admin API key that belongs to the whole Claude Enterprise organization. Whichever organization that key belongs to is the one that gets read or changed.